Before accepting work from outside people or organizations, a project owner needs clarity about what intellectual property license comes with that work. Anthropic, PBC, which owns and manages the k12-teacher-skills project, addresses this by requiring a signed agreement on file from every Contributor, whether a person or an entity. The signature indicates agreement with the license terms. The document in question is version 2.2 of the Individual Contributor License Agreement, found in the GitHub repository anthropics/k12-teacher-skills.